Creating, getting and deleting are the three operations that recur in one group of nine tools, applied to an object, to an object's attribute, and to an option of that attribute. Grouped by operation, the names are:

```
create_object
create_object_attribute
create_object_attribute_option

get_object
get_object_attribute
get_object_attribute_option

delete_object
delete_object_attribute
delete_object_attribute_option
```

All nine appear among the tools of Unify, the plugin in the Claude marketplace that finds, enriches and sequences sales prospects.